# Questions about Managed Agents deployments in the Anthropic Rust SDK

**Where are the deployment methods?**
They are in the beta namespace, on `client.beta().deployments()`. The full set is `create`, `retrieve`, `update`, `list`, `archive`, `pause`, `run` and `unpause`, eight in all.

**Which endpoints do the basic calls use?**
The collection path `/v1/deployments` takes a POST from `create(DeploymentCreateParams)` and a GET from `list(DeploymentListParams)`. The item path `/v1/deployments/{deployment_id}` takes a GET from `retrieve(DeploymentRetrieveParams)` and a POST from `update(DeploymentUpdateParams)`. Awaiting `list` gives `Page<BetaManagedAgentsDeployment>`, and the other three give `BetaManagedAgentsDeployment`.

**Does `run` return the deployment?**
No. `client.beta().deployments().run(DeploymentRunParams)` calls `POST /v1/deployments/{deployment_id}/run` and returns `BetaManagedAgentsDeploymentRun`. Code that expects a `BetaManagedAgentsDeployment` from this call has the wrong type.

**Which other call returns that run type?**
`retrieve(DeploymentRunRetrieveParams)` on `client.beta().deployment_runs()` does, through `GET /v1/deployment_runs/{deployment_run_id}`. That accessor hangs directly off `client.beta()` and is not nested under `deployments()`. Its second method, `list(DeploymentRunListParams)`, calls `GET /v1/deployment_runs` and returns `Page<BetaManagedAgentsDeploymentRun>`.

**Can a deployment be deleted?**
The deployments accessor has `archive` but no `delete`. Session threads are in the same position. Vaults, vault credentials and memory stores have both methods, and session resources are the reverse case, with `delete` and no `archive`.